**A conversation before the build: which MCP tunnel images get the proxy's CA**

Two engineers are preparing a Claude Enterprise MCP tunnel for a network whose HTTP forward proxy intercepts TLS.

**Ines:** The simplest plan is to put the proxy's certificate authority (CA) certificate in every image.

**Tomas:** There are only two images. One is `tunnel-client`. The other is `tunnel-gateway`, which runs the setup component and also `mcp-proxy`, the stack's own proxy. An image has to trust the forward proxy's CA when its connections are inspected, but that trust is what lets the forward proxy read tokens. We build what our inspection choice calls for and nothing more.

**Ines:** What are the choices?

**Tomas:** We either exempt the tunnel client or inspect all connections. With a setup token, `tunnel-gateway` gets the CA in both cases. Full inspection adds `tunnel-client` to the list.

**Ines:** On the cluster that's already running, we revoked the setup token. Does that take `tunnel-gateway` off the list?

**Tomas:** It doesn't. The setup component created that install's CA, so the install still counts as a setup token case. If setup runs again later, it can fail without the forward proxy's CA.

**Ines:** The new cluster uses our own certificates and has no setup token.

**Tomas:** There the list is shorter. If all connections are inspected, `tunnel-client` is the only image we rebuild. If the tunnel client is exempt, we build nothing and move on to configuring the forward proxy.

**Ines:** So the running cluster needs one image or two, and the new one needs zero or one.

**Tomas:** Yes, and in each case the higher number applies when all connections are inspected.